**I'm estimating how many handlers my browser automation layer needs if I wire up Claude's browser use tool myself. What's the count?**

Plan around 27 by default. A single `browser_toolset_20260801` entry in the `tools` array of a Messages API request gives Claude 27 member tools, which are the individual browser operations it can call. `navigate`, `read_page`, `left_click`, and `screenshot` are among them.

Four additional members are optional. They become available when you enable the optional members, which brings the total to 31. Your application runs each member call against its own browser. Before writing all of that by hand, look at the browser toolset class in the Python and TypeScript SDKs, which is in beta.